After a failed first call, Vapi users who turned to Claude-powered guidance were 3x more likely to reach deep activation rather than churn, the Vapi case study reported. Two other figures used call minutes as the measure: a 2x greater likelihood of hitting 10 minutes (initial activation) and a nearly 3x greater likelihood of hitting 100 minutes (the voice agent platform's milestone for sustained usage), both against users who did not engage the tool. All three results concern Composer, Vapi's AI agent for building voice agents in natural language.